**How do I see every value that's on one of our project tag keys, and what order do they come back in?**

Use the List Project Tag Values endpoint, which is part of the beta organization reference for the Claude API. Each project tag key has a list of values, and this call returns the values on that list for the key whose ID you put in the path as `project_tag_key_id`:

```
GET /v1/organizations/apps/project_tag_keys/{project_tag_key_id}/values
```

As for order, the values are sorted by their lower-case form. The comparison is made on each value after lower-casing, so a value that starts with a capital letter is placed according to its lower-case spelling.